A new hire at a translation agency, Lucía, received a settings file that a colleague exported from Claude. She dragged it into the app's settings folder on her Windows laptop, restarted, and saw no change.

The folder she found, `%LOCALAPPDATA%\Claude-3p\configLibrary\`, is the local configuration location of Claude Desktop on third-party (3P). The in-app configuration window writes to this directory, but the app doesn't read an exported **JSON config** file from it. Dropping the export there does nothing, and the same holds for the `configLibrary` directory on macOS and Linux.

The file has to come in through the app. Lucía opens the configuration window from **Developer → Configure Third-Party Inference…**, chooses **Import configuration…**, and loads her colleague's JSON config file. Configuration takes effect at launch, so she then fully quits Claude Desktop and opens it again.